A business intelligence lead at an online publisher has years of saved SQL from dashboards and notebooks, and he assumes that letting an AI agent search it will make answers far more accurate.

Anthropic's data team found otherwise. In "How Anthropic enables self-service data analytics with Claude" (June 3, 2026), it reported that giving its agent raw retrieval access to thousands of prior queries from dashboards, notebooks and prior analyses moved accuracy by less than a point. Unstructured retrieval couldn't map a new question to the right precedent.

What worked was distilling that query corpus into structured per-domain reference docs and reusable analysis patterns described in skills, which are folders of markdown the agent reads on demand. The team advises treating query history as raw material for curation, not as a source of truth the agent reads directly.